Splitting Anthropic workspaces, agents or data source lookups into a reusable Terraform module adds one requirement. Terraform has to be told, inside that module, where the Anthropic Terraform provider comes from. If the module doesn't say, Terraform searches under the name `hashicorp/anthropic`, and `terraform init` doesn't succeed. The fix is to give the module a `required_providers` block of its own that sets `source = "anthropics/anthropic"`.